Huge volumes of unstructured material and tight timelines define one kind of legal practice where, Anthropic says, Claude can make review cycles shorter and results more consistent. The tasks include reviewing expert reports, analyzing pleadings and drafting motions, drafting briefs and checking citations, preparing depositions and summarizing witnesses, and reviewing discovery documents with privilege coding. These examples appear under litigation and disputes in Anthropic's guide "Claude for the legal industry."